**Design note: separating inputs from results in a firmware-analysis agent**

This service runs on Claude Managed Agents, a beta feature (header `managed-agents-2026-04-01`), and is written with the Python SDK. Each session receives one firmware image and returns a patched image and a report.

*Input.* The image is a binary file. Binary files can be mounted in a session's sandbox, and the agent can process them with appropriate tools. We upload the image through the Files API and mount it with a `mount_path` of `/firmware/v2/image.bin`, which resolves to `/mnt/session/uploads/firmware/v2/image.bin`. No setup step builds `firmware/` or `v2/`, since parent directories are created automatically.

*Edits.* Patching in place is ruled out. A mounted file is a read-only copy, so the agent can read it but cannot modify the file we uploaded. Any changed version has to be written to a new path inside the sandbox.

*Results.* The prompt names `/mnt/session/outputs/` as that new location. Whatever the agent writes there becomes available through the Files API, scoped to the session, and we collect it with `client`, our SDK client:

```python
files = client.beta.files.list(
    scope_id="sesn_abc123",
    betas=["managed-agents-2026-04-01"],
)
for file in files:
    print(file.id, file.filename)
```

The `scope_id` filter requires that beta header, which is why the call passes it explicitly. Each listed ID can then go to `client.files.download()`.

*Timing.* An output file can show up a few seconds after the session goes idle. The collector lists again after a short delay if a file is missing, and a file that appears in the list has finished uploading.

*Portability.* Sessions on Amazon Bedrock get files without the Files API.